Earlier commands in Claude Code can be found by searching interactively with `Ctrl+R` or by stepping through them with `Up`/`Down` (also `Ctrl+P`/`Ctrl+N`). Two situations change what the stepping keys do. In a wrapped or multiline prompt covering several visual rows, they move the cursor until it reaches the first or last row, and only a further press enters history. If you have messages in the queue, pressing `Up` on the first row retrieves those queued messages rather than a past command.